**`tool_addition` and `tool_removal`: typical triggers**

`tool_addition` and `tool_removal` are the content blocks of mid-conversation tool changes, a Claude API beta (`inline-tools-2026-09-15` or `mid-conversation-tool-changes-2026-07-01`; not on Claude Sonnet 5). Applications usually send them for one of three reasons: the app switched modes, a resource became available, or a capability should be revoked. The blocks go on a `system` message appended to `messages[]`. A removal must sit immediately before an assistant message or last in `messages`:

```python
{"role": "system", "content": [
    {"type": "tool_removal", "tool": {"type": "tool_reference", "name": "get_weather"}},
]}
```